What lets Claude Code act on a project and not only reply in text is a set of actions available to Claude: it can open a file, change code, execute a shell command, search the web, or start a subagent. Each such action is called a tool. The result that comes back from one feeds the next decision in the agentic loop, which repeats gathering context, taking action, and verifying until the task is done.